`{"token": token, "mode": "best_effort"}` is the object form of `fallback_credit_token` in the fallback credit beta of the Claude Messages API. Fallback credit discounts a retry on another model after a refusal. Sent in place of the plain token string, the object makes a failing token yield the answer at the normal price where the default would be a 400 error. In Python, with `token` taken from the refusal's `stop_details`:

```python
response = client.beta.messages.create(
    model="claude-opus-4-8",
    max_tokens=1024,
    cache_control={"type": "ephemeral"},
    messages=messages,
    fallback_credit_token={"token": token, "mode": "best_effort"},
    betas=["fallback-credit-2026-07-01"],
)
```